A support lead for a coaching company gets two tickets about its Zoom Web SDK page. One coach couldn't set up small groups at all. In another meeting, an ordinary attendee tried to place a colleague into a group and was refused. She asks what the logged errors mean.

The example handler in the Zoom plugin's breakout-rooms reference (anthropics/knowledge-work-plugins), a function called `handleBreakoutError`, covers both cases. When `error.method` is `createBreakoutRoom` and `error.errorMessage` contains "not support", it treats breakout rooms as not enabled and alerts "Breakout rooms not enabled for this meeting". When `error.method` is `assignUserToBreakoutRoom` and the message contains "not host", it treats the failure as a role restriction and alerts "Only host/co-host can assign participants".

If the logs match those strings, the first ticket points to the meeting lacking breakout rooms and the second to the attendee's role.